A contributor proposing a change to Claude Quickstarts is asked to cover six things: a description of the changes, the quickstart involved, the type of change, the testing done, screenshots where they apply, and any further context. These correspond to the headings below, which make up `.github/pull_request_template.md` in the anthropics/claude-quickstarts repository on GitHub.

```markdown
## Description
## Quickstart
## Type of Change
## Testing
## Screenshots
## Additional Notes
```